Code Mode in Claude Code used to refuse to start when an installed mod hooked tool calls. Version 2.1.327 removed that refusal, so a mod of this kind no longer stops Code Mode from starting. Administrators keep control over the feature: an administrator can still keep Code Mode off through managed settings.